**Stream endpoints for a raw HTTP client**

*No SDK, just HTTP. What are the event stream paths for a Claude Managed Agents session and for one of its threads?*

Claude Managed Agents is in beta, so send the `managed-agents-2026-04-01` beta header. The two paths are:

```text
GET /v1/sessions/{session_id}/events/stream
GET /v1/sessions/{session_id}/threads/{thread_id}/stream
```

Notice that the thread path has no `events` segment. The `/events/stream` ending belongs to the session level alone, and `/threads/{thread_id}/events/stream` is not an endpoint.

A 404 on a stream URL means that the path is wrong, an ID is wrong, or the request carries no managed-agents beta header at all. The thread endpoints are beta-gated and don't exist without the header. Both paths accept `event_deltas[]` for live text previews. Quote the URL in a shell, because `[]` is a glob pattern.